**One cleanup tool, three ways to sign in**

Ingrid's agency serves three clients: one on api.anthropic.com, one on Claude Platform on AWS and one on Google Cloud (Anthropic managed). She hoped a single script with a swappable hostname would retire old environments for all of them.

The hostname is not the only difference. The examples for the Claude API's beta Archive Environment endpoint authenticate differently on each platform:

- **api.anthropic.com:** an Anthropic API key, sent as `Authorization: Bearer $ANTHROPIC_API_KEY`.
- **Claude Platform on AWS:** AWS SigV4 signing (`--aws-sigv4 "aws:amz:$AWS_REGION:aws-external-anthropic"`), with the workspace ID in the `anthropic-workspace-id` header.
- **Google Cloud (Anthropic managed):** a Bearer token from `gcloud auth application-default print-access-token`, with the project and workspace ID in the URL path.

Ingrid writes three branches for authentication and URL. All three share the POST method, a path ending in `/v1/environments/$ENVIRONMENT_ID/archive`, and the headers `anthropic-version: 2026-10-21` and `anthropic-beta: managed-agents-2026-04-01`. An archived environment cannot be used to create new sessions.